**I'm new to this, so bear with me. My Zoom project needs Claude making tool calls, but part of it is plain API code too. Where would the design-mcp-workflow skill point Claude for something like that?**

A project that mixes the two is a hybrid task, and the design-mcp-workflow skill in the partner-built Zoom plugin (anthropics/knowledge-work-plugins) tells Claude to route hybrid tasks to both `zoom-mcp` and `rest-api`. The skill gives two other routes. A task that needs only MCP, where Claude or another MCP-capable client interacts with Zoom via tool calls, goes to `zoom-mcp` alone. When Whiteboard is central to the task, Claude is told to route to `zoom-mcp/whiteboard`. The condition on that last route is that Whiteboard is central to the work.